**Skipping the preliminary call in an MCP client**

Mei writes a short nightly job for a bakery chain that makes one call to an inventory server and exits. She would rather avoid an extra request just to ask which protocol editions the server speaks, but she read the word "mandatory" and assumes she has no choice.

In Model Context Protocol (MCP) version `2026-07-28`, `server/discover` is a mandatory RPC that returns a server's supported versions, capabilities and identity, yet calling it is optional. A client is free to send any request directly and handle a version error if one comes back.

Mei's job can send its real request first, declaring its version in the `io.modelcontextprotocol/protocolVersion` key of `_meta`. It needs a handler for `UnsupportedProtocolVersionError`, which lists the server's supported versions, so that it can retry with a shared version or report an error if none exists.